Everyday questions about device performance, identity protection, privacy, or security can be asked and answered without leaving a Claude conversation. The plugin that offers this is Norton, found in the Claude marketplace. By Norton's own account in its listing, this question answering sits alongside the plugin's AI-powered scam detection, with replies given "right where you're already chatting".